**The `showClearContextOnPlanAccept` setting in Claude Code**

`showClearContextOnPlanAccept` is a Claude Code setting that affects the list of choices shown when Claude presents a finished plan in plan mode. With the setting enabled, the list gains a new first option. That option approves the plan and also clears the planning context. It joins the usual choices: **Yes, and use auto mode**, **Yes, manually approve edits**, and **No, keep planning**.